Suppose other Compliance API calls work, yet each attempt to read a linked organization's enforced settings ends in 404 Not Found. The step to take in that situation is to reach out to your Anthropic representative. Having the Compliance API turned on does not by itself cover this call, because access to the effective organization settings endpoint is switched on separately for each parent organization.